The Zoom plugin's Web Component View runbook, in Anthropic's knowledge-work-plugins repository, has a decision tree entry for the case where the Meeting SDK UI loads but cannot join. According to the runbook, the cause to check is a wrong role, a wrong ZAK, a wrong password field, or invalid meeting data. The ZAK is the credential that the same runbook lists for host start flows when needed.